# Holding one MCP server to a stricter permission mode in the TypeScript Agent SDK

A session built with the TypeScript Agent SDK (`@anthropic-ai/claude-agent-sdk`) has a permission mode, and two modes skip per-action prompts: `bypassPermissions` and `auto`. An application sometimes wants that behavior for most tools while the tools of a single MCP server still get reviewed. The `Query` method `setMcpPermissionModeOverride(serverName, mode)` covers this case by giving one server's tools a stricter mode than the session's. It needs TypeScript SDK v0.3.187 or later and works only in streaming input mode.

The `mode` argument accepts three values:

- `'default'` makes Claude Code evaluate the server's tool calls as Manual mode does.
- `'auto'` sends the server's tool calls through the auto mode classifier. If the classifier isn't available to the session, Claude Code rejects this value.
- `null` removes the override.

```typescript
await q.setMcpPermissionModeOverride("deploy", "default");

// Later: remove the override
await q.setMcpPermissionModeOverride("deploy", null);
```

Here `q` is the `Query` object that `query()` returned, and `"deploy"` stands for a server name.

The override is active only while the session itself is in `bypassPermissions` or `auto`. Under any other session mode Claude Code ignores it, so the method can't widen what the session allows.

Calling the method before the server has connected is fine. When Claude Code knows no server by that name yet, the promise resolves with `{ warning }`, but the override is still stored and takes effect once a server with that exact name connects. The warning is a check for a misspelled name and does not report a failure.